**Going directly to one particular Claude Code session**

If you already know which saved conversation you want in the Claude Code CLI, you can identify it on the command line. Knowing its name, its session ID, or where its `.jsonl` transcript file lives is enough, though a transcript location has to be an absolute path. All three values go after the same flag, `--resume`:

```bash
claude --resume <transcript-path>   # absolute path to a .jsonl transcript
claude --resume <session-id>        # by ID
claude --resume <name>              # by name
```